**`inline_agents` in `multiagent_20261001` (Claude Managed Agents)**

`inline_agents` is a setting found in both `subagents` and `workflows` of a `multiagent_20261001` configuration, sent through the beta Create Agent endpoint of Claude Managed Agents (`POST /v1/agents`, header value `managed-agents-2026-04-01`). It decides whether inline agents, which are not saved, can be defined, and it defaults to enabled in both places. If it is disabled, the `predefined_agents` list of the same member must name at least one agent.

```json
{
  "multiagent": {
    "type": "multiagent_20261001",
    "subagents": {
      "type": "enabled",
      "inline_agents": {"type": "disabled"},
      "predefined_agents": ["<agent-id>"]
    }
  }
}
```